**Missing "Publish to org" button in Claude**

A user in a Claude Team or Enterprise organization who can't find the "Publish to org" button for a skill or plugin may be in an organization that has disabled user publishing. Owners there keep their ability to add skills and plugins themselves. The button is hidden from users whenever the Publishing setting, under Organization settings > Plugins & skills > "Policy", is set to "Off".